After moving a factory's maintenance-log agent onto servers in the plant, an engineer looks for the place to list the sites its code may contact. In Claude Managed Agents (beta), the environment settings for that job, `limited` networking and its `allowed_hosts` list, apply to cloud environments. This agent runs in a self-hosted sandbox, so the engineer sets the equivalent limits on the sandbox's traffic in the plant's own firewall.

The firewall leaves a gap. It does not limit the MCP servers that an agent declares, because Managed Agents connects to MCP servers from Anthropic's servers. The engineer therefore reviews two lists by hand: the MCP servers declared on the agent, and any MCP servers that the application sets for an individual session.